Tome did not begin as a sales tool. It started as a presentation software company, and its product was an alternative to PowerPoint and Google Slides. As generative AI emerged, Tome incorporated AI features, one example being the automatic generation of slideshows. Anthropic's case study of Tome says that these features drove strong user growth.